"Building with Advanced Agent Capabilities for Claude on Vertex AI" is an on-demand workshop in Anthropic's webinar listings with three stated learning goals. Viewers learn how to maintain context across sessions and learn from past interactions. They also learn how to help agents break down complex tasks, plan sequences of actions and self-correct. The last goal is combining memory, reasoning and custom tools into agent architectures.